**Q: My Agent SDK app has a few lookup tools that only fetch data. How do I let Claude run them at the same time?**

Mark each one with the `readOnlyHint` annotation. In the Claude Agent SDK, this Boolean hint states that a custom tool does not modify its environment, and it controls whether the tool can be called in parallel with other read-only tools. Its default is `false`, so you have to opt in. Once it is `true`, Claude can batch the tool's calls with other read-only calls.

In TypeScript, pass `{ annotations: { readOnlyHint: true } }` as the fifth argument to `tool()`. In Python, pass `annotations=ToolAnnotations(readOnlyHint=True)` to `@tool`, importing `ToolAnnotations` from `claude_agent_sdk`.

The hint does not stop the handler from writing, so set it only on tools that have no side effects.